**Closing a call before it's answered: two triggers and one caveat**

Closing a call means that the Claude Managed Agents (beta) server writes an error result for it. In a session with async tools, this can happen to a call that waits on you, before you have answered. One trigger is the server ending the script that made the call. The other is an update to the agent's tools, on the primary thread, that removes the call's tool. The caveat concerns self-hosted sandboxes: a worker there can still run the call, such as when it next claims the session, so a close isn't a safeguard against the action.